After content is deleted or its retention window expires, the Compliance API has no way to serve it. That limit identifies the situations that need an export: data you must hold longer than it will be retained, and data you must keep after deletion. Copy such data out while it is still available. Everything else can stay where it is, without a duplicate store, under the default approach of direct API retrieval.